On home Wi-Fi, an account manager's deck plays its product clips. In the office, the same slides in Claude Desktop on 3P (the third-party deployment) will not load them, and the ticket lands with the network engineer.

Embedded videos in artifacts are controlled by `artifactsEmbeddedVideosEnabled` (boolean, since version 20.3155.0), which is on unless set to `false`, or off unless `true` in Claude for Government. Each player loads straight from its own site, so the office firewall has to let those sites through. The engineer allows these four hosts for YouTube, Vimeo, Loom, and Google Drive:

```
www.youtube-nocookie.com
player.vimeo.com
www.loom.com
drive.google.com
```

These four are not enough by themselves. The firewall must also allow the hosts that serve their videos.